**Four mistaken beliefs about expiry warnings on Claude Enterprise MCP tunnels**

*"No warning on the tunnel's page means nothing is about to expire."* The page in claude.ai warns 30 days before the last valid connect token or certificate authority (CA) expires. The server certificate is never included. The word "last" matters too: if another install's token or CA lasts longer, the page says nothing while yours runs out.

*"Thirty days is enough notice to replace a CA."* Under the **Your own CA** certificate option it is not. That CA must be replaced more than 90 days early. If the tunnel's page shows such a CA expiring in 200 days, the warning arrives in 170 days, while the replacement is due in fewer than 110.

*"Automatic renewal looks after the CA as well."* For installs that use a setup token or your own CA, a daily renewal signs a fresh server certificate with the install's CA once 30 days or less remain. It works with no token, no API call and no restart of that install's proxy. It does not look at the CA's expiry date, so read that date yourself on the tunnel's page.

*"A server certificate that expires in two months shows that renewal is healthy."* A distant date proves nothing. Working renewal keeps the date about 30 days away or more, so a date that is closer or already past signals a certificate that expired or didn't renew. With a later date, look again once that date is under 30 days away. Repeat the check for each install of the tunnel stack, since the server certificate's date is held in the install.